Someone who needs only a risk assessment, a quick consultation on one aspect, a revision to one component of an existing plan, or help teaching or learning a single concept is pointed to an individual skill. Larger occasions call for the full sequence of Skills 1-8: starting from scratch, pivoting or reframing in a major way, planning a grant or fellowship application systematically, preparing for a thesis committee meeting, planning a startup, or wanting a comprehensive and documented process. This guidance comes from Skill 9, the meta-framework in the scientific-problem-selection skill of Anthropic's Bio-Research plugin.